MCP Connectors give Claude access to a specific data source over the Model Context Protocol (MCP). MCP is an open standard that lets Claude query the provider's system directly rather than working off an uploaded copy. In its guide "Claude for the financial industry," Anthropic says this is important for firms with strict data-residency or entitlement requirements.